Kenji leads a small team with one sprint to spend on security. A review of his API gateway has turned up several risky combinations of settings, and he needs to know which to tackle first.

The Claude Security plugin for Claude Code ranks these for him. Its Configuration Interaction Audit, stage 3 of the attack-surface-analysis skill, has Claude order findings by two measures. One is the exposure of the affected mechanism. The other is distance from the default configuration: how many changes an operator must make from the defaults to reach the combination. Fewer changes mean the combination is likelier to be deployed. On the distance measure, a finding reached with two changes from the gateway's defaults ranks ahead of one that needs four.